A Claude Enterprise member who reaches their limit on the 28th sees spend reset when the next calendar month begins, at 00:00 UTC on the first. The reset follows UTC and the calendar. The Spend Limits API supports only this `monthly` window, though parsers should tolerate other values because the field is an open set. That field, which together with `scope` identifies a spend limit, is `period`.